**The call timed out, yet its process continues**

A call reaches its timeout and something that it launched is still going. The same can be true after you interrupt the agent. Then a few minutes pass with no calls to the sandbox, and the process may be gone although a script remains open. The thread's status offers no clue, as such work never holds a thread in `running`. All of this describes background processes in cloud environments of Claude Managed Agents with async tools, which are in beta.